`/web-setup` connects your GitHub CLI login to your Claude account, and it is one of two fixes when Claude Code refuses a pull request ultrareview because no GitHub account is connected or the connection expired. The other fix is to connect an account at https://claude.ai/connect-github. Rerun `/code-review ultra <PR#>` or `claude ultrareview <PR#>` a minute after connecting. In a session where `/web-setup` isn't available, the refusal message names only the claude.ai link.